The dpa-review skill, in the privacy-legal plugin of Anthropic's claude-for-legal repository, tells Claude what to do with the result of its federal sectoral check on a Data Processing Agreement. If a regime applies, Claude is to research the currently operative provision, cite it, and flag sectoral gaps in the deal-breakers list alongside GDPR and state-privacy gaps. If none applies, Claude is to say so explicitly with the line "no federally-regulated data categories identified; sectoral overlay n/a", which shows the reviewing attorney that the check happened.